# Decision guide: which Claude feature extends a Messages API application?

The Messages API gives direct prompting access to Claude and is available on every model. It is also eligible for zero data retention, with restrictions for Covered Models, and for HIPAA readiness. Several features build on basic requests, and the right one depends on what the application has to do next.

| Need | Feature |
| --- | --- |
| Call external services and APIs | Tool use |
| Control a desktop environment | Computer use tool |
| Work with webpages | Browser use tool |
| Receive JSON that matches a schema | Structured outputs |
| Budget tokens over a whole agentic loop | Task budgets |

**Reaching other systems.** Pick tool use when Claude should call an outside service or API. The developer gives Claude the tools, and they work from within the Messages API.

**Desktop or browser.** These two tools differ in what they operate. The computer use tool controls desktop computer environments through the Messages API. The browser use tool lets Claude navigate webpages, read them and interact with them, in a browser that the developer runs.

**Machine-readable replies.** Choose structured outputs when code consumes the response as JSON. The feature provides guaranteed, schema-validated JSON output.

**Token planning.** Task budgets apply to a full agentic loop, meaning the whole multistep run of an agent. The budget is set with `output_config.task_budget`, and it is advisory.

The statement about availability on every model describes the Messages API itself. Check model support for each of these features separately.